**`/v1/organizations/claude_code/managed_settings/rbac_groups/{rbac_group_id}`**

This path in the Claude API's beta Organization endpoints addresses the Claude Code managed settings of one RBAC (role-based access control) Group. It accepts three methods. `GET` retrieves the group's settings, `POST` creates or replaces them, and `DELETE` deletes them. Deleting has a second effect: the group is removed from `rbac_group_order`.

```
GET    /v1/organizations/claude_code/managed_settings/rbac_groups/{rbac_group_id}
POST   /v1/organizations/claude_code/managed_settings/rbac_groups/{rbac_group_id}
DELETE /v1/organizations/claude_code/managed_settings/rbac_groups/{rbac_group_id}
```